### A different description on `access_denied`

**Asked tersely:** Claude linked billing callback. `error=access_denied`, description `the request cannot be approved for this organization`. Fix?

**Answer:** Have the person select another organization. In Claude Platform OAuth linked billing (beta), that wording means the Claude organization they chose can't approve your app, and no connection between it and your user profile was made.

This description is more useful than `the user declined the request`, which several unrelated causes share and which can't tell you what happened. Here you know that the selected organization is the obstacle, so your message can say so. Send the person to approve again with a new pushed authorization request.